When a business cannot stage social posts in HubSpot, it still needs a way to get them scheduled. The worked example `okonkwo-campaign.md`, from Anthropic's small-business plugin, shows one such case: the sample company Okonkwo Mechanical is on the Starter tier, where the example says social staging is unavailable. Claude produces an importable spreadsheet file, `content-calendar-july.csv`, in place of staging. The social-content-engine skill calls this fallback the CSV path.